**Claude Approvals titles for a faulty policy file**

**This change breaks a policy file** and **Default branch policy file cannot be used** are two titles of the **Claude Approvals** check on GitHub pull requests. Both mean that the policy needs a fix, which keeps Approvals from passing. The action is the same for each: fix the policy file. Claude Approvals keeps its policy in `.claude/approvals.yml` in the repository.